**Support thread: "It works on main but my pull request gets a 401"**

**Lena:** Our workflow calls the Claude API from GitHub Actions using Workload Identity Federation (WIF). Pushes to main succeed. My pull-request run fails with a `401` `authentication_error` saying `Authentication failed`, and nothing more.

**Amir:** Every denied exchange returns that fixed message, regardless of the check that failed. Look up your attempt at `platform.claude.com/keys/workload-identity?tab=history` in the Claude Console. The entry usually carries the deny reason.

**Lena:** It shows `match_subject_prefix`.

**Amir:** So the `sub` claim in GitHub's token doesn't fit the federation rule, the configuration that decides which runs can authenticate. That's the most common cause on the GitHub Actions side, because the tail of `sub` differs among `ref:...`, `environment:...` and `pull_request` events. Our rule expects `repo:your-org/your-repo:ref:refs/heads/main`, and your run presented `repo:your-org/your-repo:pull_request`.

**Lena:** Could we set `subject_prefix` to `repo:your-org/*` and be done?

**Amir:** No. By itself that prefix accepts every repository we own, and with no `ref` constraint it also accepts `pull_request` runs from forks. Anyone who can open a pull request against one of those repositories could get a federated Anthropic token.

**Lena:** Then the rejection is intended?

**Amir:** For this rule, yes. We keep `match` as narrow as the use case allows. If we ever loosen the prefix to cover several event types in this repository, we'll pin the protected branch so that pull-request runs and feature branches stay out:

```json
"claims": { "ref": "refs/heads/main" }
```

A release branch can go there instead of main.